**How do I see the version history of my agent on Amazon Bedrock?**

*Question:* I have a Claude Managed Agents agent on Amazon Bedrock. Is there an API call that lists all its versions?

*Answer:* Yes. Use List Agent Versions, a beta endpoint of the Claude API on Amazon Bedrock:

```
GET /anthropic/v1/agents/{agent_id}/versions
```

Replace `{agent_id}` with the ID of your agent. The call covers one agent at a time, so the result holds the versions of that agent only. They arrive in the response's `data` array, one page of results per request. The HTTP method is GET, and on Bedrock the path begins with `/anthropic/v1/` and ends with `/versions`.